**Q: I'm wary of a report whose math drifts from day to day. What keeps the morning pulse in Claude for Manufacturing consistent, and what happens if code can't run?**

The morning-plant-pulse skill does its join and report steps in a compute engine that ships with it, so every run computes the same numbers the same way:

```
python3 -I <this skill's folder>/scripts/pulse_compute.py --exports <export folder> \
  --out pulse-output [--day YYYY-MM-DD] [--profile <profile_path>] [--rates <rates_path>]
```

If the engine cannot run because there is no code execution, or if it exits non-zero, the skill tells Claude to do the two steps as written: the join through `data-consolidate` and the report through `daily-production-report`. Claude must say which of the two failures happened, and it must never mix engine results with results from the written steps.